The `content` field of a `compaction` block normally holds the conversation summary written by threshold compaction, a Claude Messages API beta (header `compact-2026-01-12`, edit `compact_20260112`). It is `null` when no summary is generated, which the Python SDK represents as `None`. The API ignores such a block and nothing is compacted, so the original messages have to stay in the list.